Messages kept as hashes are sometimes converted to typed objects, and Claude API Ruby SDK v2 (API version `2026-10-21`) sets two conditions on that step. First, a role must be present and must be one of user, assistant, and system; otherwise an `ArgumentError` is raised. Second, the values must arrive as keyword arguments, so a hash is splatted rather than passed positionally. Both rules belong to `MessageParam.new`:

```ruby
hash = { role: :user, content: "Hello, Claude" }
Anthropic::MessageParam.new(**hash)
```